**A colleague told me an Agent Skill is just one Markdown file. Where would a helper script or API reference even go?**

Your colleague is describing the simplest case. An Agent Skill is a directory, and `SKILL.md` is the main instructions file inside it. Other files can sit alongside it. A custom `pdf-processing` Skill, for instance, could be laid out like this:

```
pdf-processing/
  SKILL.md          (main instructions)
  FORMS.md          (form-filling guide)
  REFERENCE.md      (detailed API reference)
  scripts/
    fill_form.py    (utility script)
```

Here the API reference is `REFERENCE.md` and the helper lives under `scripts/`. These extras make up Level 3 of the Skill, the content loaded as needed. Claude accesses a Level 3 file only when it is referenced, so mention each one in your instructions.